**Whenever one of my MCP tools fails, I plan to end the error message with "try the call again." Is that a safe default?**

Not for every failure. When a failed call might have changed data, the MCP tool's error message should tell Claude not to retry it. Claude can't see the code your tool runs, so the message is its only clue about what happened.

Consider a `book_room` tool that sends a booking to a booking API. If the call fails in a way that might have left the booking recorded, write that into the message, for example: "The booking might have been saved. Don't retry this call." In version 2 of the MCP Python SDK, you send such a message by raising a `ToolError`, which also marks the result as failed.